The dcf-model skill in Anthropic's anthropics/financial-services repository builds sensitivity table axes symmetrically around the base case of a discounted cash flow model. Its rule is:

```
axis_values = [base - 2*step, base - step, base, base + step, base + 2*step]
```

An odd count of values guarantees a center cell. In the skill's illustration, a base WACC (weighted average cost of capital) of 9.0% produces rows from 8.0% to 10.0%, and a base terminal growth rate of 3.0% produces columns from 2.0% to 4.0%, both in steps of 0.5 percentage points.